**Is it fine to write my SKILL.md as "You should do this, then you should do that"?**

Not under the guidance in plugin-dev's skill-development skill for Claude Code plugins. It says to write the entire skill in imperative/infinitive form, meaning verb-first instructions, and not in second person.

The language should be objective and instructional. The recommended shape is "To accomplish X, do Y", and the two shapes it replaces are "You should do X" and "If you need to do X". The stated reason is that this style maintains consistency and clarity for AI consumption, since the skill is created for another instance of Claude to use.